`ZoomMtg.join()`, the call that enters a meeting in the Zoom Meeting SDK Web Client View, has four required parameters in the Zoom plugin's `zoom-meeting-sdk-web-client-view` skill. `signature` is an SDK JWT from the backend, and from v5.0 onward it must include the appKey prefix. `meetingNumber` is the meeting or webinar number, as a string or a number. `userName` is the display name. `passWord` is the meeting password, written with a capital W.

```javascript
const joinPayload = {
  signature: signature,
  meetingNumber: meetingNumber,
  userName: userName,
  passWord: passWord
};

ZoomMtg.join(joinPayload);
```